A region that is stored in your AWS configuration rather than passed in code can still reach the beta client for Claude Platform on AWS, depending on the language. In TypeScript (`AnthropicAws`) and Rust (`aws::Client`), the lookup moves on to the AWS config file once the environment variables have been tried. In Java, nothing is read from the environment until one specific call is made. That call uses the default AWS Region provider chain, whose checks include the config file and EC2 instance metadata, and it is `AwsBackend.fromEnv()`.